A help-desk lead at a university gives Claude only a list of category definitions, and neighboring categories keep getting mixed up. She also has an archive of tickets that staff labeled by hand. Retrieval-augmented generation (RAG), which fetches relevant records and adds them to the prompt, puts that archive to use. The Python function `rag_classify` in the Claude Cookbook guide "Classification with Claude", which runs on Claude Haiku 5.5 (`claude-haiku-5-5`), extends a simple classifier in three steps.

First, it retrieves the 5 most semantically similar training examples from the guide's vector database:

```python
def rag_classify(X):
    rag = vectordb.search(X, 5)
```

Second, it formats them as few-shot examples, meaning solved cases shown in the prompt, in XML with `<query>` and `<label>` tags. Third, it injects them into the prompt before asking Claude to classify the new ticket `X`. Each ticket gets its own examples.